**Content type for files in classic Claude projects**

Project files in a classic Claude project are handled by text extraction only, meaning Claude pulls the text out of each file. Multimodal PDFs are the exception to this rule. Additional token limits may also apply, depending on how long the extracted content is. This describes classic projects, since the new version of projects has different limits.